**I'm designing a database table for Claude Academy data. What does one enrollment record from the Admin API look like?**

Here is one for a course still underway:

```json
{
  "type": "academy_enrollment",
  "id": "acen_01JABCDEFGHXYZ",
  "actor": {
    "type": "user_actor",
    "user_id": "user_01J3K4L5M6N7P8",
    "email_address": "sam@example.com"
  },
  "course_id": "acco_tk9do23ky8ac",
  "course_title": "Claude Code 101",
  "status": {
    "type": "in_progress"
  },
  "created_at": "2026-10-03T16:20:00Z",
  "updated_at": "2026-10-04T09:12:30.500000Z",
  "badge_issued_at": null
}
```

The nine top-level fields are `type`, `id`, `actor`, `course_id`, `course_title`, `status`, `created_at`, `updated_at` and `badge_issued_at`. The `type` value is `academy_enrollment`, while `actor` and `status` are nested objects. All times are in UTC. A member never has more than one enrollment in the same course, so your table needs at most one row for each member and course pair.